After editing a rule so that Claude would be blocked from fewer hosts, a developer at a sports ticketing company marks the ticket done. A tester reopens it: the old hosts are still blocked. The log shows that the edit returned `409`.

The Claude Tag API refused the update with `domain_already_exists`. The edited version would have had the same `match` and `action` as another domain entry (a rule that allows or blocks hosts) in the same Bundle. When an update fails this way, the entry still allows or blocks what it did before, which explains what the tester saw.

The developer should look at the other entry, whose ID is in `error.details.domain_id`. If it replaces the edited one, she deletes the entry that she tried to update, and the existing one stays. The Claude Tag API is in beta and open to Claude Enterprise organizations only.